Oskar manages laptops at an engineering consultancy and wants to push one company message to Claude Desktop on 3P (third-party mode) through an MDM (device management) profile, without disturbing settings that come from elsewhere.

He can put `organizationAnnouncement` (since version 5.1231.0) in that profile. Alone in the profile, or there with app-behavior keys only, it keeps other settings and wins over the message from the Admin Console.

Such a profile has costs that Oskar should check before deploying. All devices should be updated first. A first profile blocks WSL; the related key is `disableWslSessions`. If the profile lands on top of a configuration made in Setup, it also takes Code's shell offline on macOS and Linux until Setup sets `allowedEgressHosts`. Since his engineers use Code daily, Oskar sets `allowedEgressHosts` in Setup before the profile goes out.